Ben used Claude Duet to buy supplies while he renovated his kitchen. The work is finished, and he no longer wants his assistant linked to his Shopify wallet.

What he needs to remove is the Shop Pay connection. Shop Pay is Shopify's wallet, which Claude Duet (a research preview for Pro and Max plans in the US) uses to pay for purchases he approves. It's built into Claude Duet and isn't listed in the connectors directory, and Ben disconnects it inside Claude Duet:

1. Select your Claude Duet avatar.
2. Select payments, then choose Shop Pay.
3. Select "Disconnect".

The Shopify connector, which lets Claude work in a Shopify store, is separate from Shop Pay. If Ben uses that connector, he can go on using it without Shop Pay.